A regional bakery chain wants an agent to forecast flour orders from last year's sales spreadsheet. The developer has been pasting rows into the prompt and would rather hand over the whole file.

Claude Managed Agents (beta) handles this with a `file` resource, an input attached to a session when the session is created. It takes two steps. Upload the file through the Files API, then put the returned ID in the session's `resources` array as `file_id`. In the TypeScript SDK, where `agent` and `envId` are an existing agent and environment ID:

```ts
const file = await client.beta.files.upload({
  file: fs.createReadStream("data.csv"),
});

const session = await client.beta.sessions.create({
  agent: agent.id,
  environment_id: envId,
  resources: [
    { type: "file", file_id: file.id, mount_path: "/data.csv" }
  ],
});
```

The upload comes first because the session needs the ID. Resources are resolved during session creation, so a bad `file_id` surfaces on the create call.